A video production startup is about to open its editing assistant to paying customers. The assistant is a Claude Managed Agents (beta) agent, and its render function, run by the startup's Python client as a custom tool, often takes ten minutes. The prototype uses one short loop over the session's event stream, and the lead developer wonders whether it can ship.

For a client that real users depend on, the starting point is Anthropic's reference custom tool loop if either condition holds: a call can need approval, or a call can take over 325 seconds. A ten-minute render passes that threshold, so the reference loop fits even without approvals.

The simple loop halts on tool errors and failed sends, and it cannot cope with dropped streams or restarts. The reference loop can reconnect, restart and retry sends. It requires Python 3.11 or later and `anthropic` 2.19.0 or later.